**Best way to distribute Claude Code mods to a team?**

*We've been passing zips around, and with several mods and a growing team it's getting messy. What's the intended setup?*

List the mods in your own marketplace. Since a Claude Code mod is a plugin, the marketplace can be a private repository with one directory for each plugin, and teammates install and update the mods with the `/plugin` commands. If you want everyone who works in a given repository to have the marketplace added, register it in that repository's settings. Sending a directory or `.zip` is the route meant for a few people, while a rollout to a whole organization goes through an administrator and managed settings. Check each mod with `claude plugin validate` before listing it.